Some submissions of a Sign in with Claude OAuth app (beta) are approved immediately, and the others wait for Anthropic's decision while test users carry on signing in. Watch the publisher's inbox, since the outcome normally arrives there by email. A yes opens sign-in to every Claude user and shows as **Active**. A no keeps access with test users, shows as **Not approved**, and leaves Anthropic support as the way to request a second look. The waiting period itself is labeled **In review**.